Matching on `stop_reason` sorts Claude API replies by why they ended. In the Rust SDK (the `anthropic` crate, in beta), the field is an optional value on the response `message`, so the patterns are wrapped in `Some(...)`. The `StopReason` enum comes from `anthropic::types::messages`. This version logs refusals and truncation as errors and prints the text in every other case.

```rust
use anthropic::types::messages::StopReason;

match message.stop_reason {
    Some(StopReason::Refusal) => eprintln!("Refused: {:?}", message.stop_details),
    Some(StopReason::MaxTokens) => eprintln!("Cut off: raise max_tokens"),
    _ => println!("{}", message.text()),
}
```